# Incident review: the token that was never sent

**Background.** A team in a Claude Console organization ran this Python SDK job against the beta Usage and Cost Analytics API. It prints total tokens for each model and day that had usage, biggest `total_tokens` at the top.

```python
client = anthropic.Anthropic()

rows = client.beta.organization.analytics.usage.list(
    starting_at="2026-09-01T00:00:00Z",
    ending_at="2026-09-08T00:00:00Z",
    time_bucket_width="1d",
    group_by=["model"],
    limit=10,
)

for row in rows:
    print(f"{row.starting_at} {row.group.model}: {row.usage.total_tokens}")
```

**What happened.** The team moved the job to an `org:admin` access token by setting `ANTHROPIC_AUTH_TOKEN`. Later they found that the job had gone on authenticating with its old Admin API key.

**Cause.** `ANTHROPIC_API_KEY` was still defined on the host. The SDK prefers the key whenever both variables exist, and the `ant` CLI behaves the same way.

**Fix.** They unset `ANTHROPIC_API_KEY`. For a second job that makes direct HTTP calls, they removed `x-api-key` and sent the token in an `authorization: Bearer` header.

**Ruled out.** Headers were not at fault, since the SDK supplies `anthropic-beta` and `anthropic-version` itself. Output longer than ten lines was also normal: the SDK requests further pages during the loop, and `limit=10` sets the page size only.

**Follow-ups.** The team is adopting a Workload Identity Federation rule with the `org:admin` scope, available to Console organizations, so that the job receives short-lived tokens and no long-lived key can leak. Any collector that keeps an Admin API key gets its own, stored in a secrets manager and rotated regularly, with a key expiration set at creation to enforce the rotation.